The Claude Tag API is in beta and is open only to Claude Enterprise organizations. Each request has to carry the beta header:

```text
anthropic-beta: experimental-claude-tag-2026-10-21
```

When that header is absent, every endpoint answers with `404`. The same status comes back from every endpoint when the API isn't enabled for the calling organization, so confirm that yours is a Claude Enterprise organization.